A freshly issued GitHub token can be applied to a Claude Managed Agents (beta) session that already has the repository mounted as a resource. Three values are needed in PHP: the repository resource's ID, the session's ID and the new token. Only the resource ID is passed by position; the other two are passed by name. The call is `$client->beta->sessions->resources->update`. Taking `data[0]` below assumes the repository is the first resource listed.

```php
$listed = $client->beta->sessions->resources->list($session->id);
$repoResourceId = $listed->data[0]->id;

$client->beta->sessions->resources->update(
    $repoResourceId,
    sessionID: $session->id,
    authorizationToken: 'ghp_your_new_github_token',
);
```